**Worked Example: Two Shoppers Use J.Crew's Style Advisor**

Style Advisor, the AI stylist that J.Crew launched on JCrew.com on November 12, 2026, uses Claude to recommend complete outfits. Two imagined shoppers show the different ways a conversation with it can begin.

**The first shopper has an event to dress for.** She has been invited to a beach wedding and has no particular item in mind, so she describes the occasion. Style Advisor answers with complete looks drawn from J.Crew's own photo shoots. She studies them and refines her request, and she can go on refining from there. Anthropic's article on the launch calls this kind of shopping "a visual conversation." Had she been headed to a first job interview, a vacation or a holiday party, she could have named that occasion and received recommendations for it.

**The second shopper has a piece to build on.** He has found a sweater he likes and starts with that one item. Style Advisor suggests the pieces that complete the look around it.

**What the two cases share.** Both shoppers are shown how pieces go together in an outfit. Libby Wadle, Chief Executive Officer of J.Crew Group, described the aim at launch as challenging the traditional model of online shopping and "moving beyond individual product searches toward a more connected and inspiration-led experience." She said that J.Crew's work with Anthropic brings together decades of the brand's styling, merchandising and creative expertise.